**Worked Example: One Release, Four Expo Plugin Skills**

Suppose a developer has added the Expo plugin from the Claude plugin marketplace and wants to try an Expo app on a simulator, release it, patch it and check the patch. Four of the plugin's skills match those steps, and the listing marks every one as a paid EAS service.

*Step 1: try the app remotely.* The developer wants to see the app on both iOS and Android. The `eas-simulator` skill runs and controls it on a remote simulator hosted on EAS cloud. Since the skill holds the current syntax, its description says to read it before any `eas simulator:*` command is run.

*Step 2: submit to the stores.* With `eas-app-stores`, the developer configures build and submit profiles in `eas.json`, then builds and submits with EAS. The destinations it covers are TestFlight, the iOS App Store and the Google Play Store.

*Step 3: set up over-the-air (OTA) updates.* A later fix changes only JavaScript and assets. The `eas-update` skill covers that kind of update through EAS Update, using expo-updates and EAS CLI, and it applies when running:

```
eas update:configure
```

*Step 4: check the published update.* The developer turns to `eas-update-insights` to see crash rates, payload size, unique users, and install and launch counts. The same skill shows, per channel, how users divide between embedded and OTA.